**The first host is serving the new certificate now. The hosts we added later sync from it automatically, right? (Claude Enterprise MCP tunnel, Docker Compose.)**

Don't count on that: copying is a step you perform. When you switch to a certificate authority (CA) that setup added, you work on the first host and then copy the new certificate to every added host. Hold the tool call test until each added host has the new server certificate, and revoke the old CA only after that test passes. Running setup on an added host is not a substitute for the copy, because there it can add a second CA to the tunnel and replace that host's certificate.